**Commits and checkouts made outside the session**

A commit or checkout that happens somewhere other than the Claude Code session still turns up in the session's view of its changes, because the open pane keeps polling the repository's HEAD. Claude's own file edits and shell commands trigger refreshes as well. The polling runs only while the pane is open. This is the pane that `/diff` shows, implemented by Claude Code's built-in `diff` mod.